On Claude Enterprise, only an Owner or Primary Owner meets the role requirement for bringing an AWS KMS key into Claude; on Claude Platform, that person must be an Organization Admin. Holding the right role isn't enough by itself. The organization also needs Anthropic's approval for Access Transparency, a Compliance API that is switched on, and the key feature enabled for it. These are the starting conditions for customer-managed encryption keys (CMEK) with AWS KMS.